**`BetaAnalyticsUser`**

`BetaAnalyticsUser` is an object in the Claude platform's beta organization Analytics API that represents a user in the organization. It has three fields. The `type` field is the object type and is always `"user"`. The `id` field is a tagged user identifier such as `user_...`, and `email_address` is the user's email address.

```
BetaAnalyticsUser object
  type: "user"
  id: string
  email_address: string
```